`IClosedCaptionController` and `IEmojiReactionController` are Zoom Windows Meeting SDK controller interfaces whose names lack the "Meeting" prefix that their getters carry. The first handles closed captions and the second handles emoji reactions. The Zoom plugin's architecture guide, in Anthropic's knowledge-work-plugins repository, obtains them from the meeting service like this:

```cpp
IClosedCaptionController* captionCtrl = meetingService->GetMeetingClosedCaptionController();
IEmojiReactionController* emojiCtrl = meetingService->GetMeetingEmojiReactionController();
```